Marek, a data engineer, pastes a git clone URL for one of his company's plugin repositories into Claude Code, and the marketplace is refused. His administrator is puzzled, because the policy allows `acme-corp/*`.

The explanation lies in how an owner wildcard (a `github` entry like `"repo": "acme-corp/*"`, supported on v2.1.223 or later) matches in each key. In `strictKnownMarketplaces`, the allowlist, it covers only sources written as `owner/repo`. A git URL that clones the very same repository does not match. The owner is also compared case-sensitively, so `Acme-Corp/plugins` fails against `acme-corp/*`. Marek should add the marketplace as `acme-corp/plugins`, with matching case.

The blocklist `blockedMarketplaces` is broader. There the wildcard catches any spelling, including git URLs that resolve to the same github.com repository, and it ignores the case of the owner name.